Before leaving for a two-week trek without signal, the developer of a crossword clue generator writes a script that shuts the app down near the end of each month. He fears that heavy traffic will put extra charges on his Claude Max subscription.

That charge can't happen. The app runs on the monthly Claude API credits included with Max, which arrive in his linked Claude Console organization, and API usage is never charged to a Claude Max, Ultra, or Team plan. Once the organization has neither included nor purchased credits left, its API requests stop until the next monthly API credits arrive.

One kind of organization works differently. If an organization is invoiced through Anthropic sales, usage beyond the API credits is billed as usual. His organization isn't invoiced that way, so an empty balance means paused clues rather than a bill.